# Troubleshooting: the Admin API refuses to attach your customer-owned bucket

With Enterprise Frontier Safeguards (EFS, in beta) on Claude Platform, a workspace can use customer-owned storage, meaning your own Amazon S3 or Google Cloud Storage bucket. An Admin API attach request sets a workspace to use a bucket and can carry two fields, `safeguards_storage` and `transcripts_storage`.

**Symptom: a 400 error refusing the bucket in `transcripts_storage`.**
A failed check changes nothing, so the `safeguards_storage` from that request isn't attached either. Whichever check failed, one option is to repeat the request with `transcripts_storage` removed. Should Anthropic accept the shorter request, `safeguards_storage` is the only thing attached.

**Symptom: the shorter request returns `transcripts_storage_required`.**
Dropping the field didn't work. Switch to a bucket that is able to receive Transcripts and Safety Cases, or get in touch with your Anthropic account team.

**Symptom: an Amazon S3 bucket activated successfully, but the attach is refused.**
Look at the bucket's default encryption key. Anthropic checks the bucket a second time when you attach it, so a key that changed after activation, on a bucket that no workspace uses yet, leads to a refusal.

**Symptom: a Google Cloud Storage attach fails with an `encryption` check.**
The response has status 400, `error.details.error_code` is `storage_verification_failed`, and `error.details.failed_checks` includes the `encryption` check. This combination means that the bucket's current default key isn't the key it had when you activated it. Restore the original key before you send the attach request again.